**Lab exercise: two runs against the Claude Academy enrollments list**

*Prerequisites.* You need a Claude Enterprise organization that doesn't have HIPAA readiness enabled, the latest Python SDK, and an Enterprise Admin API key with the `read:academy` scope in the `ANTHROPIC_API_KEY` environment variable. An enrollment is one member's record in one Claude Academy course.

*Task 1.* Read every enrollment through the Admin API and print each `updated_at`.

```python
import anthropic

client = anthropic.Anthropic()

for enrollment in client.organization.academy.enrollments.list(
    order_by="updated_at", order="asc", limit=1000
):
    print(enrollment.id, enrollment.updated_at.isoformat())
```

*Question.* An organization has 2,400 enrollments. How many lines print?

*Answer.* All 2,400. The loop requests more pages by itself, and `limit=1000` only decides how large each page is.

*Question.* Which enrollment prints first, and why choose that order?

*Answer.* The one whose last change lies furthest in the past. With `order_by="updated_at"` and `order="asc"`, a later run can begin at the last enrollment that this run read.

*Task 2.* Keep the largest `updated_at` from Task 1 and fetch only what changed since.

```python
changed = client.organization.academy.enrollments.list(
    updated_at_gte="2026-10-08T18:04:10.250000Z",
    order_by="updated_at",
    order="asc",
    limit=1000,
)
```

*Question.* Is `changed` an exact list of differences?

*Answer.* No. Unchanged enrollments can appear in it, and enrollments that left the list aren't reported. It might also skip an enrollment whose member rejoined the organization, or whose email address or course title changed.